Some Claude API integrations leave earlier messages untouched, keep the top-level `system` prompt fixed and send the same set of `tools` on every request of a conversation. Provided that nothing alters those three parts indirectly either, such an application never notices the check that models like Claude Haiku 5.5 and Claude Mythos 5.2 run on replayed `thinking` blocks, which requires a match with the conversation that produced them. For this kind of integration, a preserved-thinking migration is unnecessary.